Sofia commutes by bus and has a nearby-stops widget that Claude for iOS made for her. It keeps listing stops several blocks from where she stands.

By default, a custom Claude widget gets a location rounded to about one kilometer. To give this widget her exact location, Sofia turns on Exact location on the widget's page. A widget that uses location can send it to Claude and to the sites she allowed, even while the Claude app is closed.

She also remembers the iOS location prompt appearing on her plain habit counter, which puzzled her. iOS asks for location access once for Claude widgets, and the request may appear on a widget that doesn't use location. Custom widgets are in beta on the Pro, Max, and Ultra plans.